After six years with the same retail warehouse, a senior analyst knows which column was superseded and which of two lookalike tables to query. That knowledge lives in his head, and he wants to hand it to the Claude agent his team is setting up.

"Field Naming Gotchas" is the section for it in the warehouse analytics skill template from Anthropic's June 3, 2026 article "How Anthropic enables self-service data analytics with Claude." It collects hard-won one-line rules, with placeholders for three kinds plus about a dozen more:

```markdown
### Field Naming Gotchas
- Use `[field_x_v2]` NOT `[field_x]`
- [Two similarly-named tables report the same metric at different grains — which to use]
- [Which of two plausible sources is canonical for the headline metric]
- [… a dozen more hard-won one-liners …]
```

The first rule picks a field version, the second chooses between tables at different grains (levels of detail), and the third names the canonical source. He replaces each bracket with his own rule.